A moving company's automation runs in two places. A low-code workflow tool sends raw HTTP requests, and an operations engineer runs commands with an `ant` CLI installed long ago. Both are about to start labeling claude.ai projects with branch codes.

Those labels are project tags, a Claude Enterprise feature in beta, and every request to the project tag endpoints must carry `ce-project-tags-2026-10-09` in the beta header. What the developer does about it differs by client.

In the workflow tool, the value has to be added by hand to each request, reads and writes alike, since nothing else supplies it. With an SDK or the `ant` CLI, the header is sent automatically and no extra code is needed. The condition is that the SDK or CLI is the latest version, so the engineer's old installation needs an update before the first call.